**Before and After Claude at Blank Metal: A Comparison**

Blank Metal is an AI-native engineering firm whose primary tool is Claude Cowork, an Anthropic product that lets Claude complete tasks autonomously. In a customer Q&A with Anthropic, Chief Revenue Officer Elli Rader compared several kinds of work before and after the firm moved them to Claude. The times below are her reports.

| Work | Before | After |
|---|---|---|
| Data analysis, forecasting, research | Days | Minutes |
| Handling 3 to 10 leads daily | Days of research, scoring and data entry | A couple of hours for a full day's volume, using a lead processor plugin in Cowork |
| Finding meeting availability | At least an hour a day comparing a locked-down Microsoft calendar with Google Calendar by hand | A single prompt naming the people needed and the client |
| Proposals and statements of work (SOWs) | A multi-hour drafting process | A structured first draft in minutes |

Some details qualify these rows. The lead processor's saving is at least a couple of hours a day across four people. The scheduling prompt places holds on everyone's calendars and returns a bulleted list of open times to paste into an email. For proposals and SOWs, what arrives in minutes is a first draft.

Two other uses come without a time figure. Competitive research on prospects is pulled together before calls so the team walks in prepared, and a meeting processor skill analyzes the conversation afterward.

Rader called Claude a structural advantage for a small company, noting that repetitive tasks can run in the background and leave people free for higher-leverage work.